Once everything is converted to one common format, the security feed at a freight brokerage looks uniform, and nobody can tell which system produced a row or what kind of record it originally was.

For Security posture activities from Anthropic's Compliance API, the mapping to OCSF 1.6.0 (Open Cybersecurity Schema Framework, an open schema for security events) answers both questions in `metadata`. Origin comes from two constants that the pipeline writes on every event: `metadata.product.vendor_name` is `Anthropic`, and `metadata.product.name` is `Compliance API`. The kind of record comes from the activity's `type`, copied unchanged to `metadata.event_code`.

```json
{
  "metadata": {
    "event_code": "org_security_control_attestation_updated",
    "product": { "vendor_name": "Anthropic", "name": "Compliance API" }
  }
}
```

The brokerage can then group rows by product and break them down by event code.